Gabriel's agent platform connects to dozens of third-party MCP servers. For each one, his client asks to be told when the catalog of watchable event types changes. Some servers stay silent for weeks, and he cannot tell whether nothing changed or the request was never accepted.

The MCP Events extension (SEP-3415, Final, created 2026-10-05) gives him the answer in the acknowledgement. After his client sets `eventsListChanged` to `true` in the `notifications` filter of `subscriptions/listen`, the server sends `notifications/subscriptions/acknowledged`. A server that agrees to honor the request echoes `eventsListChanged` there. A server that did not declare `listChanged: true` in its extension settings leaves the field out of the acknowledged filter.

Gabriel therefore inspects the acknowledged filter per server. Where the field appears, he can wait for `notifications/events/list_changed`. Where it is absent, the server has not agreed to send that notification, and `events/list` remains available for reading the current types.